The owner of three pizza shops wants a weekly report but dreads a long questionnaire. How much will she have to spell out?

A sample in the reference of the report-builder skill, part of Anthropic's Small Business plugin, shows the line between inferring and asking. The example request is: "Every Monday: sales by location vs last year, AR aging, labor percent." AR aging sorts open invoices by how far past due they are. The metric, the grouping and the comparison come straight from that sentence, so they are inferred without a question.

Only two things needed asking. The first was the labor denominator, meaning what payroll is divided by, and the second was the AR grouping. The sample's Notes field records the answers: labor is measured against revenue, not total costs, and AR aging is company-wide, not split by location.